**When an MCP server asks my client to run an LLM prompt, does the user just approve once at the start?**

The Model Context Protocol sampling message flow has two human-in-the-loop review points, not one. The first comes before the model runs: the client shows the user the server's sampling request, the user reviews it and approves or modifies it, and the client forwards the approved request to the LLM. The second comes after the LLM returns its generation: the client presents that response for the user to approve or modify before sending it back to the server.

Sampling is deprecated as of protocol version `2026-07-28`, so new implementations SHOULD NOT adopt it, and existing ones SHOULD migrate to direct integration with LLM provider APIs.